**Q: I was browsing the claude-for-financial-advisors repo and saw `providers/cais/ask-caisey.md`. What is that kind of file for, and how is the folder named?**

That is a provider file. In Anthropic's Claude for Financial Advisors plugin, provider files hold whatever is particular to asking one provider's system, meaning the things that change when that system changes. The contributing guide names three: how to word a question to the system, which conversation a question belongs in, and what to do with an answer only that system gives. The path pattern is `providers/<provider>/<job>.md`, with one folder per provider. A folder takes the same name that the provider's connector is keyed under in `.mcp.json`, the file where connectors are declared.